HR, IT or the whole staff may end up reading a draft AI usage policy, so its header is adapted to signal the audience. The draft header reads "DRAFT FOR INTERNAL LEGAL REVIEW — NOT FOR DISTRIBUTION", and three companions travel with it: a sources block, a reviewer note and an adoption checklist. Claude is told to produce this package by policy-starter, the drafting skill in Anthropic's ai-governance-legal plugin within the claude-for-legal GitHub repository.